**Q: A theme mod I installed turns my session window's title bar bluish, and I'm not a fan. Do I have to uninstall the whole mod or edit its code?**

Neither is necessary. That tint comes from a color named `bg-title-bar`, which a Claude Code mod can set for a Code tab session opened in its own window. Mods can do this in Claude Desktop v19.28495.1 or later, or v19.56994.1 or later with a third-party provider.

You can override it from the window itself. Use the **Window options** button in the window's title bar, and choose either a color of your own or no color. Your choice takes the place of the mod's tint.